**The `index` field in a streamed Claude API response**

The `index` field identifies which content block a delta applies to when a Claude API response is streamed. A delta is an incremental change to a content block. Several consecutive deltas can carry the same `index`, which means that they all modify the same block. This description matches the evaluation set of the Claude Cookbook guide "Retrieval augmented generation", published July 2, 2024 and written for Claude 3-era models.